The `devexpress-office-file-api-presentation` skill comes with the DevExpress Office & PDF File API plugin, listed in the Claude marketplace. Its purpose is building .NET applications with the DevExpress Presentation API. That API creates, reads, modifies and exports PowerPoint presentations programmatically, and it does so without Microsoft Office.